**Fast mode status by model: Claude Opus 5.5, Claude Opus 5 and Claude Opus 4.8**

Fast mode is a feature of Anthropic's API whose release status depends on the model. When Anthropic ended the research preview for Claude Opus 5.5, it left the preview in place for two other models. The practical difference shows up in a beta header, `fast-mode-2026-02-01`, which is sent with fast mode requests during the preview.

| Model | Fast mode status at the announcement | `fast-mode-2026-02-01` header |
|---|---|---|
| Claude Opus 5.5 | Out of research preview | No longer needed, and harmless if sent |
| Claude Opus 5 | Still a research preview | Keep it on requests |
| Claude Opus 4.8 | Still a research preview | Keep it on requests |

For Claude Opus 5.5, the end of the preview removed two requirements. Nobody has to ask for access to use fast mode with that model, and requests to it can go without the beta header. Anthropic states that nothing breaks if existing code continues to send the header.

The same announcement set out rate limits for Claude Opus 5.5 by usage tier. A default fast mode rate limit for the model was given to each of the Start, Build, and Scale tiers.

Claude Opus 5 and Claude Opus 4.8 did not share in the change of status. Anthropic's instruction for those two models is to "keep the beta header on requests," since fast mode on them was still a research preview when the Opus 5.5 preview ended.